When a Claude Enterprise administrator cares about the contents of just one plugin marketplace, the Plugin list from the Claude API can be narrowed to it. The marketplace is identified by an ID that begins with `marketplace_`, such as `marketplace_01HxQ3v9KpZ2mTn8RwLc4Ys7`. That ID is passed to List Plugins (`GET /v1/organizations/plugins`) in the optional `marketplace_id` query parameter. Organizations with HIPAA readiness enabled and Claude Platform (Claude Console) organizations have no access to this endpoint.